The maintainer of a travel-booking assistant merges stored conversations from two companies after an acquisition. She suspects that some of the model's saved reasoning is being discarded, and she has been comparing replies by eye to guess where.

Claude Platform can report the drops directly. Claude Fable 5.2 and Claude Mythos 5.2 thinking blocks (the parts of a response that hold the model's reasoning) are dropped without an error when they're sent from an account that neither produced them nor is linked to the one that did. Sending the `thinking-binding-controls-2026-08-01` beta header makes the response name every dropped block in its `input_transformations` field, marked with `reason: "organization_binding_mismatch"`. This reporting is offered on the Claude API and on Claude Models on Google Cloud (Google managed). Her code can check for that reason and log the affected conversations.